`liveArtifactsEnabled` was added for third-party (3P) deployments in Claude Desktop v18.57950.1 (2026-12-08). It controls live artifacts, the interactive pages that Claude saves on people's computers. If the key is unset, live artifacts are on. Setting it to `false` turns them off, and the existing ones then show only as a saved picture.